**Archiving a session thread on Amazon Bedrock**

Archiving a thread in the beta Managed Agents API for Amazon Bedrock takes a `POST` request to the thread's own path with `/archive` added at the end. A caller supplies two identifiers, the `session_id` of the session and the `thread_id` of the thread being archived.

```
POST /anthropic/v1/sessions/{session_id}/threads/{thread_id}/archive
```

In Anthropic's API reference for Amazon Bedrock threads, the name of this operation is Archive Session Thread.